Zero data retention with Anthropic was a condition that one customer placed on its move to Claude, and by the customer's account Anthropic accepted it. The customer was Otter, whose product is an AI Meeting Assistant. Otter's Richard Tasker listed it as one of the company's requirements and said of the agreement, "that was key for us." Anthropic's case study treats privacy and security requirements like this one as crucial to Otter's choice.